**Effort under adaptive thinking: frequency and depth**

When a Claude model runs with adaptive thinking (the mode where Claude itself determines when and how much to think), `effort` affects two dimensions of its reasoning: how often it happens and how deep it goes. Higher levels lead Claude to think more readily and for longer. Lower levels let it bypass thinking altogether on simpler problems. Claude Sonnet 5.5, where adaptive thinking is the default, is one model to which this applies.